**What issuer, keys and algorithm do I configure to verify Claude Tag tokens at my gateway?**

Use a standard JSON Web Token (JWT) or OpenID Connect (OIDC) library with these values:

- **Issuer:** `https://identity.anthropic.com/agents`, matched exactly.
- **OIDC discovery document:** `https://identity.anthropic.com/agents/.well-known/openid-configuration`.
- **Signing keys:** the JSON Web Key Set (JWKS) named by `jwks_uri` in the discovery document, which is `https://identity.anthropic.com/agents/jwks.json`.
- **Algorithm:** accept ES256 only.

When a token arrives with a key ID your gateway doesn't recognize, refetch the key set first and reject the token only if the key is still unknown. A valid signature isn't sufficient alone: the gateway must also confirm that the token's subject belongs to your organization.